**Q: What key and scope for `GET /v1/organizations/plugin_marketplaces`?**

Two credential types work with List Plugin Marketplaces, an endpoint in the Claude API's beta Plugins API:

- An Admin API key that carries either the `read:plugins` scope or the `read:org_audit` scope.
- A Compliance Access Key that carries the `read:compliance_org_data` scope.

The second option has a condition: `read:compliance_org_data` is accepted only while the Compliance API is enabled. When the Compliance API isn't enabled, the remaining route is an Admin API key with `read:plugins` or `read:org_audit`. The right scope isn't enough by itself, because the Plugins API is open only to Claude Enterprise organizations, and not to Claude Platform (Claude Console) organizations or those with HIPAA readiness enabled.